**Keeping bulk data out of the main agent: StockPilot's forecasting skill**

The `forecasting` skill from the StockPilot workshop, an inventory-agent exercise in the anthropics/cwc-workshops repository, justifies its use of a subagent by context isolation. Spotting seasonality and promo effects requires the full 90-day sales history, about 90 rows for each SKU involved. Loading those rows into the main agent's context would crowd out the rest of its task. A subagent has a context window of its own, so it can do the analysis there and hand back a small JSON result.

This reasoning shapes the delegation message. The main agent delegates to the callable agent named `forecaster` and sends only the SKU, the product flags and the horizon. It does not send the history rows. The forecaster has Bash access to the same `/mnt/user/data/` directory and computes over the full history itself, which keeps the 90 rows in the subagent's context rather than the caller's.

The reply has four fields:

```
{forecast_qty, confidence, method, flags}
```

The skill tells the main agent to parse this JSON strictly. A malformed reply counts as an error, and the agent is not supposed to guess around it.

Sweeps across many products are handled by a script rather than by repeated tool calls. The original StockPilot agent made 100+ calls to `get_stock_level` and `get_sales_velocity` on eval task F1. For jobs like the daily low-stock check, the skill replaces that loop with a single command:

```bash
python .claude/skills/forecasting/batch_days_of_cover.py 20
```

It returns JSON for the 20 most urgent SKUs, ordered by days-of-cover.